**Q: I pointed my desktop-automation agent at Claude Opus 5.5 and it says the computer tool type isn't supported. Do I need a different beta header?**

You need a different tool type, and no beta header at all. On the Claude API, Claude Opus 5.5 refuses a `tools` entry of type `computer_20251124` with a 400 reading `'claude-opus-5-5' does not support tool types: computer_20251124.` The message continues with `Did you mean one of` and a list of accepted types. Declare the computer toolset instead:

```json
"tools": [{"type": "computer_toolset_20260801"}]
```

That entry takes no `name` and no display size, so remove those fields too. Claude Opus 5.6 and Claude Sonnet 5.6 also reject `computer_20251124` with a 400, and for those two models the rejection holds on Amazon Bedrock as well.